**Q: The drill-me versus explain-to-me setting in Anthropic's law-student plugin only affects Socratic drilling, doesn't it?**

It reaches further than that. The learning style you choose in Part 2 of `/law-student:cold-start-interview`, part of the claude-for-legal repository, feeds three skills: `/law-student:socratic-drill`, `/law-student:irac-practice` and `/law-student:cold-call-prep`. Drill-me means pushback on your answers without being given the answer, while explain-to-me means scaffolding comes first and testing second. So the setting bears on IRAC essay practice and cold-call preparation as well as on Socratic drilling. What you pick at setup is a default, and it can be overridden for any single session.